**Can I try out Sign in with Claude before submitting my app?**

*I assumed nothing would work until Anthropic approved it, so I was going to publish first and debug afterward.*

You can test earlier than that. For Sign in with Claude, the beta feature that lets people use their Claude account to sign in to your app, testing comes before review. After you add the sign-in button to your login page, test the app with up to 10 test users. Then verify your app's domain, and finally publish the app for review.

Anthropic reviews the app before everyone can use it. Domain verification and review can be skipped if your organization has invoiced billing or the app is limited to your own organization.